**`wait` answer when the user has written (async tools)**

The answer to a held `wait` call on the Claude Messages API is due as soon as the user sends a message. Stop holding, answer the call, and place the user's text last in the same `user` message, after any late results. If a tool call stays running, Anthropic recommends ending the answer's `content` with a space and then this text:

```text
If a message from the user follows that you have not answered and it needs a tool call, make that call now. Otherwise write your reply in a response with no call, even if you can only say that the work is still running. Do not call wait in that response.
```